**I've used the advisor server tool on the Messages API. Can I carry `max_uses` and my `advisor_tool_result` parsing over to Managed Agents?**

Neither transfers. Both surfaces let a working model consult an advisor model for guidance, but Claude Managed Agents (beta) configures and delivers it differently.

On the configuration side, the `advisor` setting in the agent's `multiagent` block accepts just `type` and `model`. The fields `max_uses`, `max_tokens`, and `caching` don't exist there. Prompt caching for the advisor happens automatically.

For delivery, Managed Agents uses thread events in place of `advisor_tool_result` blocks. The advice reaches the session's primary thread as an `agent.thread_message_received` event, so your parser should watch for that. Managed Agents advisor models are not available on Amazon Bedrock.